**Adding team instructions after the control plane's prompt**

To give every self-hosted Claude Code session team instructions while keeping the prompt that Anthropic's control plane sends, pass the two separately. The control plane's prompt arrives at the runner's wrapper script as file flags inside `"$@"`, so forward those as they are. From Claude Code v2.1.283, the team's text can follow as `--append-system-prompt`, and it is applied after the control plane's prompt:

```bash
exec "$CLAUDE_RUNNER_CLAUDE_BIN" "$@" --append-system-prompt "$(cat /opt/team-instructions.md)"
```

Linux caps a single argument, so text of 128 KB or more goes into `CLAUDE.md` in the runner image. Self-hosted environments are a Team and Enterprise public beta.